**Trying the guided demo on another Claude model**

To see the company-briefing agent of the Agent SDK workshop run on a model other than `claude-sonnet-4-6`, two steps are enough: put a different model ID in one setting, then re-run the demo from the repo root. One swap that the workshop proposes for this Python agent on the Claude Agent SDK is `"claude-opus-4-6"`. The setting that takes the model ID is named `MODEL`.

```python
MODEL = "claude-opus-4-6"
```

```bash
./workshop demo
```